**I'm new to bookkeeping. When something doesn't reconcile in the month-end-prep skill, what labels might I see, and what do they mean?**

The reconciliation logic in month-end-prep, a skill in Anthropic's Small Business plugin, uses three flags when payment processor deposits and QuickBooks deposits fail to match:

- DATE_MISMATCH means the amount matches within USD 0.50 but the date does not. The skill's settlements reference calls this usually a timing difference and low priority.
- MISSING_IN_QB means a processor deposit was not matched at all in QuickBooks.
- UNMATCHED_DEPOSIT means a QuickBooks deposit matches no processor record. It may be ACH, a check or other income.

The last two point in opposite directions: MISSING_IN_QB starts from the processor's record, and UNMATCHED_DEPOSIT starts from the QuickBooks entry.